`forward-proxy-ca.crt` goes through a two-stage update when the certificate authority (CA) of a forward proxy changes for a Claude Enterprise MCP tunnel stack whose images were built for that proxy.

1. Before the change, place the old and the new certificate in the file together, build the images, pin the digests, and apply the change.
2. After the change, build, pin, and apply again with only the new certificate.

At no other time does the file contain two CAs.